**Every response suddenly logged as refused**

A monitoring job flags all of its Claude API traffic as refused, including responses that answered normally. Its test was this Python line:

```python
refused = response["stop_details"] is not None
```

That test relied on the default behavior, in which `stop_details` is `null` unless the stop reason is `refusal`. The setting that breaks it is Resumable Messages, which puts `stop_details` on all responses and gives it a `type` equal to `stop_reason`. Comparing `stop_reason` with `"refusal"` is the check to use.